The note folder for a sailing-club assistant sits on the same server as the app's configuration. Its handler checks paths when files are read or created, and only confirms the opening characters. Deletes and moves go through unchecked.

This leaves the Claude memory tool implementation open to directory traversal, where a path climbs out of its intended folder. `/memories/../../secrets.env` starts with `/memories` and can still reach files outside that directory. The tool is client-side and the application runs every operation that Claude requests, so the defense is the developer's job.

The handler must validate every path in every command: `view`, `create`, `str_replace`, `insert`, `delete` and `rename`, including both `old_path` and `new_path`. Besides the prefix check, it should resolve each path to its canonical form and verify that the result remains inside the memory directory.